**Q: Does Cowork start from scratch, or does it know what I've told Claude in chat? And what if I mentioned health stuff?**

Claude Cowork in the cloud shares the memory you use in chat, so Claude can begin with what it already knows about how you work. Health information counts among the topics some people consider sensitive, and by default Claude doesn't save those. It does so only if you turn on **Include sensitive topics in memory** in Settings > Your Claude (Settings > Memory in the older Settings layout). Some information is never saved, including government ID numbers, criminal history, financial account numbers, and immigration status. At any time you can view, edit, and delete what Claude remembers.